When a rock band ends its contract, a tour-management service wipes two things from Claude Managed Agents: the band's saved logins and the agent's accumulated notes about venues. The developer's mirror database clears the login rows one at a time, while the note rows stay behind waiting for per-item notices that never come.

The two deletions notify differently. Deleting a vault, which holds credentials, fires `vault.deleted` plus one `vault_credential.deleted` for each underlying credential. Deleting a memory store fires `memory_store.deleted` alone. The deletion cascades to the store's memories and versions without per-memory events, so that single webhook is the signal.

The handler can therefore remove credential rows as their own events arrive, but on `memory_store.deleted` it must drop every mirrored note for that store in one step. In both cases no object remains to fetch, so treat the event as final.